Empowering engineers while keeping deployment safe is the goal behind one piece of advice for enterprises adopting auto mode, the Claude Code setting that has a classifier block potentially harmful actions. The recommendation is to lean in and to build the right controls. It came from Evan Magnussen, who manages platform engineering at Garner Health, a healthcare technology company that rolled out Claude Code to all 550 employees, and it appeared in an Anthropic article dated August 7, 2026.